Get Bundle Plugins, a beta endpoint of the Claude API, answers a successful request with status 200 and a JSON object describing the Plugins that a Claude Tag Bundle holds. In the response below, the Bundle named in `bundle_id` holds one Plugin, listed in `plugin_ids`, and `type` is `"bundle_plugins"`:

```json
{
  "bundle_id": "capp_011CZkZjLP1cWxj5EtMmdgbq",
  "plugin_ids": [
    "plugin_01JyHfbRkZvD1gW7oTqXc3Ne"
  ],
  "type": "bundle_plugins"
}
```